**`budget=None`: return value, event and permanence**

`budget=None`, passed to `client.beta.sessions.update` in the Python SDK, strips the spend cap from a Claude Managed Agents (beta) session.

```python
unbudgeted_session = client.beta.sessions.update(session.id, budget=None)
print(unbudgeted_session.budget)  # None
```

Three things follow. The returned session's `budget` attribute is `None`, any work that the budget had paused resumes, and the update produces a `session.updated` event whose `budget` is `null`. The call is final for that session, which cannot be given a budget afterward.